**We only need a couple of frames per second from Zoom RTMS video. A colleague says that at such a low rate we should take JPG or PNG rather than H.264. Is she right?**

She is. The RTMS media-types reference in the partner-built Zoom plugin for Claude, part of anthropics/knowledge-work-plugins, states the rule this way: "Use JPG/PNG when fps <= 5, H.264 when fps > 5". At 2 fps you are under that threshold, so set the video `codec` to 5 for JPG or 6 for PNG. A rate of exactly 5 fps still falls on the JPG/PNG side. Should you later go above 5 fps, for instance to the typical 25, the same rule points you to H.264, which is `codec` 7.